**How can I check that a stored MCP OAuth login still works?**

*I keep OAuth credentials for an MCP server in a vault on the Claude API. Is there a way to test one without starting an agent and waiting for a failure?*

The beta Managed Agents API has an endpoint for this: `POST /v1/vaults/{vault_id}/credentials/{credential_id}/mcp_oauth_validate`. It live-probes the credential against the MCP server configured for it and reports the result, so the answer reflects an actual attempt to authenticate. The path takes two parameters. `vault_id` identifies the vault that contains the credential, and `credential_id` is the unique identifier of the credential you want validated. Send the `anthropic-beta: managed-agents-2026-04-01` header with the request.